A principal on Claude Platform on AWS might call models successfully yet lack permission to upload or delete a file, change a workspace, or manage skills, user profiles, encryption keys, or telemetry destinations. The same principal might be unable to create, update, archive, delete, process, or rotate anything in Claude Managed Agents. This is the expected result when its only IAM policy is `AnthropicInferenceAccess`, because that AWS managed policy grants none of those operations.